To end up holding an `IZoomVideoSDKSession*` in the Zoom Video SDK for Linux, call `sdk->joinSession(ctx)`. Three things come first. The `sdk` pointer is produced by `CreateZoomVideoSDKObj()`. An event delegate such as `MyDelegate`, derived from `IZoomVideoSDKDelegate`, is registered through `sdk->addListener(new MyDelegate())`. Finally, `ctx` is a `ZoomVideoSDKSessionContext` filled with the session's settings. The partner-built Zoom plugin documents this sequence under the name "Session Join".

```cpp
IZoomVideoSDK* sdk = CreateZoomVideoSDKObj();     // 1. SDK singleton
sdk->addListener(new MyDelegate());               // 2. delegate
ZoomVideoSDKSessionContext ctx;                   // 3. configure and join
ctx.sessionName = "my-session";
IZoomVideoSDKSession* session = sdk->joinSession(ctx);
```